**Sensitivity label blocking in Claude: what it is and whom it reaches**

Organizations use Microsoft Purview sensitivity labels to mark Microsoft 365 content. With sensitivity label blocking, an Owner or Primary Owner of a Claude organization connects a Microsoft Entra tenant (one per Claude organization) and picks labels from a list. Claude then doesn't work with content carrying those labels in the Microsoft 365 connector or in Claude for Excel, PowerPoint, Word, and Outlook.

The limit falls on Claude. It holds even when the user can normally open the file, and Microsoft 365 permissions stay unchanged. Because some files and surfaces aren't covered, the setting shouldn't replace the organization's own access controls.

The feature is in beta for Enterprise plans. Organizations that have enabled HIPAA, or that have FERPA or zero data retention terms, can't use it. Hybrid deployments and government and national clouds are also excluded.

Its reach differs by product. In Anthropic's Microsoft 365 connector, the tenant is what counts: anyone using the connector with a work or school account from that tenant is affected, including people outside the Claude organization. When a second Claude organization connects to the same tenant, labels chosen by either one are blocked in the connector.

In the Excel, PowerPoint, Word, and Outlook add-ins, the Claude sign-in is what counts. Blocking applies to members signed in to the add-in with an account in the Claude organization. Add-ins that use a third-party platform, such as Amazon Bedrock or a gateway, have their own settings.

When the open document, email, or draft has a blocked label, or one that Claude can't check, the add-in's pane shows a message and Claude doesn't work with the item. One gap exists: if an add-in can't load the organization's list, Claude may read and work with blocked content until the list loads.